# Three mistaken assumptions about containing Claude Code mods

A mod is a plugin whose code runs inside Claude Code with your permissions. People sometimes rely on protections that don't restrain one.

**"Sandboxing is on, so the mod is isolated."** Mods aren't sandboxed. What the sandbox isolates is the Bash commands that Claude runs. If a mod starts a process, that process runs outside the sandbox.

**"I set `CLAUDE_CODE_ENABLE_FUNCTION_HOOKS=0`, so mods are off."** That environment variable dates from early access. Starting with v2.1.287, Claude Code ignores it, and mods are on by default, so the `0` keeps nothing off. Delete the variable from wherever you set it.

**"My `deny` rules always hold."** That depends on Claude Code's built-in guard. Unless the guard prevents it, a mod can approve many tool calls that `deny` rules, `ask` rules, or `PreToolUse` hooks would block. A user's mod can't do so by default once the guard is loaded.

You can verify the guard's state on Claude Code v2.1.333 or later. Open a local terminal session, run `/plugin`, switch to the **Built-in** tab, and search for the mod named `cc-plugin-sec-default`. Then read the result:

| What the **Security default** row shows | Guard in that session |
| :- | :- |
| A check mark | Loaded |
| `off by your organization` | Not loaded |
| The row doesn't appear | Not loaded |

The result describes the session in which you checked.